**Q: Where do I pass my own subscription ID when creating an MCP webhook? How else would the server know a second call is a refresh?**

You don't pass one. SEP-3415, the MCP Events Extension proposal created 2026-10-05, has no client-generated `id`. A webhook subscription is identified by a compound key, `(principal, delivery.url, name, arguments)`: who asked, where it delivers and what it listens for.

`principal` is the server's canonical identifier for the authenticated subject, such as an OAuth `sub`, an API key ID or a service-account name. `arguments` is compared by canonical-JSON equality. The server uses this key for idempotent upsert on `events/subscribe`, for lookup on `events/unsubscribe`, and to isolate tenants. A second subscribe call with the same four values therefore refreshes the existing subscription.